Updating the credentials or domains in a Claude Tag Bundle (a named set of access that Claude, working as a Slack teammate, can use) is a write operation in the Claude Tag API. So are edits to instructions, repositories, and plugins, attaching or detaching a Bundle, channel setup and removal, and settings changes. All of them need `write:claude_tag` on the Enterprise Admin API key. Viewing Claude Tag's Slack settings and Bundles needs `read:claude_tag`.